An engineering manager is writing onboarding notes for new helpers on the Claude Cookbooks project and wants to describe, in order, what happens between picking an issue and anything appearing on GitHub.

The review-issue command, kept in `.claude/commands/review-issue.md` in anthropics/claude-cookbooks, spells out that sequence for Claude in eight steps:

1. Gather issue context.
2. Classify the issue.
3. Check for related context.
4. Draft a response.
5. Suggest labels.
6. Present the review.
7. Get user approval.
8. Take action, if approved.

The order matters for her notes. The first six steps collect information, draft and present, while posting a comment, adding labels or closing the issue waits until step eight, after the person running the command has approved it in step seven.